# When to retry, fix or wait: reading Admin API outcomes for EFS storage

Scripts that set up customer-owned storage for Enterprise Frontier Safeguards (EFS, in beta) send `inference_data_privacy` settings so that a workspace keeps Sealed Safety Data in the customer's Google Cloud Storage bucket. Different outcomes call for different reactions, and a blind retry is wrong for some of them.

**A create that returns `workspace_created_incomplete`: never repeat it.** A Create Workspace request can carry the same settings as an attach, spelled `inferenceDataPrivacy` in Java and PHP and `InferenceDataPrivacy` in C# and Go. The result is a workspace with the bucket already attached, running on EFS even if the organization has Legacy Zero Data Retention. When this request returns `workspace_created_incomplete`, the workspace has been created.

**An attach that fails with a documented attach error code: fix the cause.** The reason is in `error.details.error_code`. Such a failure leaves everything unchanged, except where the `message` lists changes that were saved, so read the `message` as well. With `storage_verification_failed`, the required actions are in `error.details.failed_checks`. Registering a different bucket should wait until the Anthropic account team has been contacted. With `human_review_on_with_external_storage`, add `human_review` of type `disabled` to the same request, because attaching by itself doesn't disable Anthropic Human Review. With `approval_required`, the missing piece is Anthropic's approval to turn Human Review off.

**An attach that succeeds: wait for evidence.** The change is not immediate. Confirm that objects show up in the bucket before sending any traffic that has to be stored there.